**Troubleshooting: advisor consultations in Claude Managed Agents (beta)**

The advisor is the model a session's primary thread consults mid-turn; each consultation gets its own thread named `anthropic.advisor`.

*Symptom: the advice event contains only `[{"type": "redacted"}]`.*
Nothing is broken. The advisor model decides whether advice is client-readable, following the same plaintext or redacted split as the Messages API advisor tool. With a redacted advisor such as `claude-opus-5-6`, no client surface shows the text, but the agent received all of it on the server. Readable text arrives only from a plaintext advisor such as `claude-opus-4-8`, which pairs only with agents on `claude-opus-4-8` or below.

*Symptom: sending an event returns a 400 after replaying earlier message content into the session.*
Check whether the copied content holds a `redacted` block. Clients are not allowed to send those blocks, so any event with one is refused. Remove it from what you send.

*Symptom: a consultation failed, yet the agent kept working.*
That is the designed behavior. A failed consultation never fails the agent's turn. The agent is given a generic notice and carries on. The same holds when you abandon a consultation on purpose with a `user.interrupt` that carries the advisor thread's `session_thread_id`.

*Symptom: an interrupt meant to skip the advisor stopped everything.*
The `user.interrupt` was sent at session level, without `session_thread_id`. During a consultation, that form halts every thread in the session, including the primary, and terminates the advisor thread without delivering any advice. To drop only the consultation, name the advisor thread in the interrupt's `session_thread_id`.